**Q: First time trying `claude --permission-mode bypassPermissions`, and a warning popped up. What happens if I say yes or no? Will it show every time?**

The dialog appears the first time you start an interactive Claude Code session with `bypassPermissions` enabled. It asks you to accept responsibility for actions taken without permission checks.

If you accept, Claude Code sets `skipDangerousModePermissionPrompt` to `true` in `~/.claude/settings.json`, and later sessions skip the dialog. If you decline, Claude Code exits. In non-interactive mode no dialog is shown at all.

Before accepting, confirm you're in an isolated environment such as a container, VM, or dev container without internet access.